**Q: Someone told me Claude's fast mode goes through a separate service, which would put it outside zero data retention. True?**

That's mistaken. Fast mode uses the same Messages API endpoint as a standard request. The difference is faster inference, giving up to 2.5x higher output tokens per second on supported models at premium pricing.

Fast mode is eligible for zero data retention (ZDR), and ZDR applies regardless of the speed setting. A request with `speed: "fast"` and a request at standard speed are treated alike in that respect.

One exception needs checking: ZDR restrictions apply to Covered Models. Find out whether the model you plan to run in fast mode is a Covered Model before relying on the eligibility.